The Ask-Once, Then Route Convention governs overlapping systems in the estate-and-tax-brief skill of Anthropic's Claude for Financial Advisors plugin. It applies when tools are found for more than one CRM, or for more than one system serving any read other than Step 4, the titling cross-check. The order is fixed: identify the household in one system with a name search only, ask the advisor once which is the household's book of record, then dispatch that read to that system alone. The CRM the advisor names is also where Step 8 writes. Non-overlapping reads still go out in the first message.